**Frameworks and voices in Writing Skills: a comparison**

The Claude marketplace lists a plugin called Writing Skills that contains two kinds of skill for AI agents: measurable frameworks and character voices. The table sets them side by side, using the plugin's short description at claude.com/marketplace/plugins/writing-skills.

| | Frameworks | Voices |
|---|---|---|
| Term in the listing | "measurable frameworks" | "character voices" |
| Number of skills | 9 | 7 |
| Share of the plugin | 9 of 16 | 7 of 16 |
| Names given in the short description | plain language, ASD-STE100, AP journalism, GOV.UK, Orwell's rules | none |
| Format | portable SKILL.md files | portable SKILL.md files |

**Where the groups differ.** The word "measurable" is attached only to the frameworks. Size also separates them, since nine skills are frameworks and seven are voices. Someone checking whether Writing Skills covers GOV.UK or AP journalism will find both on the framework side, along with Orwell's rules, ASD-STE100 and plain language.

**What the groups share.** Adding the 7 voices to the 9 frameworks gives the plugin's total of 16. The listing presents all of them under one description, as production writing-style skills meant for AI agents. Both kinds also use the same format: whether a skill is a framework or a voice, Writing Skills supplies it in SKILL.md form, described in the listing as portable.